**Author-written text and Claude Approvals classifiers**

A classifier run in Claude Approvals (public beta for Team and Enterprise organizations) reads text written by the pull request's author, such as the title, description, and commit messages. That text can try to steer the answer that the classifier gives, and a rule that depends on the answer uses it to help decide who has to approve. On paths that matter, ask for a person in a rule that reads no classifier.